Test coverage across existing codebases rose 10%, commits became more reliable thanks to better solution documentation, and execution speed improved by 2x according to the team's own report. These results came from Claude Code, Anthropic's tool for delegating coding tasks from the terminal, and the coverage gain was achieved with Claude Sonnet 4.0 powering it. The company that saw them was CRED, a fintech platform in India profiled in an Anthropic customer story.